# Product Brief: Removal Buttons for an Internal Managed Agents Dashboard

Our internal dashboard lists Claude Managed Agents (beta) resources. The first mockup puts "Archive" and "Delete" on every row, but the SDK does not offer both operations everywhere. Each row should show only the actions that map to a real method.

| Resource | Archive | Delete | Other |
| --- | --- | --- | --- |
| Agents | yes | no | |
| Session Threads | yes | no | |
| Environments | yes | yes | |
| Sessions | yes | yes | |
| Vaults | yes | yes | |
| Credentials | yes | yes | |
| Memory Stores | yes | yes | |
| Session Resources | no | yes | |
| Files | no | yes | |
| Skills | no | yes | |
| Memories | no | yes | |
| Memory Versions | no | no | `redact` |

**Agent rows.** The word "archive" suggests something that can be restored, which is false for agents. Require a confirmation with this wording: "Archiving is permanent. This agent will become read-only, new sessions will be unable to reference it, and it cannot be unarchived." Do not build a "Restore" button, because the API has no operation behind it.

**Memory screens.** Three nested levels behave differently. The store row gets two buttons, a memory inside it gets Delete alone, and a version of that memory gets a single Redact action wired to `memory_stores.memory_versions.redact`.

**Files and Skills.** These two APIs are out of beta and need no beta header. Their rows show Delete only, like Session Resources and Memories.